**Timing question for Ruby: by the time I can see my tool's output in the runner, has it already gone to Claude?**

Not yet, and that gap is where you make edits. The beta tool runner in Anthropic's Ruby SDK has no hook that returns tool results to you. When `runner.next_message` returns, the runner has added the turn's results automatically as the last entry of its message list, and they wait there until the next request sends them to Claude:

```ruby
message = runner.next_message
tool_results_message = runner.params[:messages].last
```

`runner` is the object from `client.beta.messages.tool_runner(...)`. Modify the blocks in that entry before you continue the loop. A typical change is adding `cache_control` to enable prompt caching on a result, or transforming the tool output.